**My Claude Docs tabs are already visible next to the text, but pressing Return on the doc tabs button does nothing for me. I use a screen reader. How do I get into that list?**

The doc tabs button doesn't open the list of doc tabs when it's shown beside the text. Press Tab from the doc's toolbar to reach it. Your screen reader exposes it as the "Tabs" landmark.

There are two more routes in a doc you can only view or comment on. Pressing Escape from the text goes straight to the list. If the toolbar has no buttons for you, pressing Tab from the panel's header reaches the list as well.